A policy analyst at a think tank wanted to browse every betting market related to a broad subject area and then narrow down. Searching each platform by its own labels frustrated her, because she had to learn a separate tagging scheme for every site.

Lukka Prediction Markets Data MCP, a Claude connector, sorts events under PMCS, short for Prediction Market Classification System. PMCS is a hierarchy with five levels. It starts at category, moves through supersector, macrosector and midsector, and ends at subsector. The purpose is to let a user navigate by subject matter instead of by tags specific to one venue. The analyst could begin at a broad category and work downward to the subsector that matches her research. The connector's tool list includes `prediction-markets___GetPredictionMarketsTaxonomy` and `prediction-markets___GetPMCSstats`.